**What each marketplace record contains**

Oleg builds internal dashboards for a hospital software vendor. He is laying out columns for a table of plugin marketplaces and needs to know which fields each row can show, and which ones make stable labels.

Each object in `items`, returned by the `anthropic_beta_plugin_marketplaces` data source of the Anthropic Terraform provider (public beta), has nine read-only attributes: `created_at`, `default_installation_preference`, `id`, `last_sync_ended_at`, `last_sync_read_sha`, `name`, `owner`, `source` and `sync_status`. `created_at` is an RFC 3339 timestamp. The `id` carries the prefix `marketplace_`. The `name` is fixed for the plugin marketplace's lifetime, so his labels will not drift.

```hcl
data "anthropic_beta_plugin_marketplaces" "all" {}

output "rows" {
  value = [for m in data.anthropic_beta_plugin_marketplaces.all.items : {
    id      = m.id
    name    = m.name
    created = m.created_at
  }]
}
```